# Annotated code: sorting out an automatic pause

When a scheduled deployment in Claude Managed Agents (beta) hits an unrecoverable error while creating a session, it records a failed deployment run and pauses itself. The deployment's `paused_reason.error.type` mirrors that run's `error.type`, whereas a pause made by a call shows `{"type": "manual"}`. This Python helper prints a hint for each failed run.

```python
HINTS = {
    "agent_archived_error": "look for an archived subagent",
    "environment_archived_error": "the environment is archived",
    "unknown_error": "look for a retired model",
}

for run in client.beta.deployment_runs.list(
    deployment_id=deployment.id,
    has_error=True,
):
    print(run.created_at, HINTS.get(run.error.type, run.error.message))
```

**First hint.** An agent that references an archived subagent fails at the next trigger with `agent_archived_error`, and the deployment pauses. Update the agent to remove or replace that subagent.

**Second hint.** An archived environment also produces a failed run and a pause. An archived vault behaves the same way.

**Third hint.** A retired model can be used in three places: the deployment's agent version, its advisor, or an agent that it lists. Any of them makes the next scheduled trigger record `unknown_error` and pause the deployment. Claude Platform on AWS is the exception. There the deployment remains active, and every scheduled trigger records `session_creation_rejected_error` until the agent is updated and the deployment is moved to the agent's latest version.

**After an agent fix.** A deployment runs one version of its agent and holds on to it when the agent changes, so two more calls are needed:

```python
client.beta.deployments.update(deployment.id, agent="agent_01ghi789")
client.beta.deployments.unpause(deployment.id)
```

Passing the same agent ID again in `agent` (`Agent` in C# and Go) moves the deployment to the latest version. Unpausing, needed only if the deployment is paused, clears `paused_reason`.